**Session management in the Claude Agent SDK: when it applies**

Session management in the Claude Agent SDK matters when you send several prompts that should share context. A session is the conversation history the SDK accumulates during a run, and managing it is how a later prompt builds on an earlier one. A one-shot task, meaning a single prompt with no follow-up, requires nothing extra: one `query()` call handles it. In TypeScript that call looks like this:

```typescript
import { query } from "@anthropic-ai/claude-agent-sdk";

for await (const message of query({
  prompt: "Analyze the auth module",
  options: { allowedTools: ["Read", "Glob", "Grep"] }
})) {
  if (message.type === "result" && message.subtype === "success") {
    console.log(message.result);
  }
}
```